**Storage region status `not_configured`**

`not_configured` is one of five `type` values in the per-region `status` map of an enabled `storage` control, the setting that assigns your own Cloud Storage bucket to each region for Claude on Google Cloud's Agent Platform. It means that no bucket is set for that region. The Claude API returns it from the beta Get Google-Managed Project Data Controls endpoint as a `BetaGoogleManagedProjectStorageRegionNotConfigured` object.